# Decision guide: which Cowork setting controls what, and which activity records it

Four organization-level Cowork settings sound related but govern different things. Each one produces a pair of activity types in the Claude Compliance API (`GET /v1/compliance/activities`).

**Should members be able to let Claude act with no approval request?** That is the "Act without asking" mode. Enabling it is recorded as `org_cowork_act_without_asking_mode_enabled`. After `org_cowork_act_without_asking_mode_disabled`, members can no longer let Claude act without asking for approval.

**Should Claude be able to approve its own actions after a safety check?** That is the "Auto" permission mode, a separate setting whose defining feature is the safety check. Its types are `org_cowork_auto_mode_enabled` and `org_cowork_auto_mode_disabled`.

**Should one approval of a connector tool cover later uses?** That is the "Always allow" option for connector tools. With it enabled (`org_cowork_mcp_always_allow_enabled`), a member approves a connector tool that can make changes once, and later uses are allowed automatically. With it disabled (`org_cowork_mcp_always_allow_disabled`), every use of such a tool requires approval. Read-only connector tools are not affected by this setting in either state.

**Should Claude open websites during a session?** That is the in-app browser, which lets Claude open and use websites in a browser pane during members' Cowork sessions. Look for `org_cowork_browser_pane_enabled` or `org_cowork_browser_pane_disabled`.

A fifth question concerns location: **should sessions run on Anthropic's side?** Running Cowork in the cloud means that members run sessions in Anthropic-hosted remote environments. The organization's choice appears as `org_cowork_remote_enabled` or `org_cowork_remote_disabled`.